**Q: Is it all-or-nothing with streaming and Claude's web search tool? I assumed searching would force me to wait for one complete response.**

No, the two work together. When a Messages API request enables streaming and includes the web search tool (which gives Claude access to current web content), the search events arrive inside the same stream as Claude's text. You receive the block that carries the search query, then the block that carries the results, then Claude's cited answer.

Expect one gap: the stream pauses while the search itself runs, between the query and the results. That pause is a normal part of a streamed search turn, and events continue once the results come back.